Rosa runs a small online shop and gives Claude Code long cleanup jobs on her storefront code while she packs orders across the room. She keeps walking back to the screen, only to find that Claude either is still working or has been waiting ten minutes for her answer. A kitchen timer hasn't helped.

An audible cue fits her need. Claude Code's `preferredNotifChannel` setting, with the value `"terminal_bell"`, gives a terminal bell when Claude is waiting on her. She adds it to her Claude Code settings:

```json
{
  "preferredNotifChannel": "terminal_bell"
}
```

This setting provides the bell outside screen reader mode, the opt-in plain-text interface for tools such as VoiceOver and NVDA. Rosa uses the regular visual interface, so it applies to her sessions.